# Troubleshooting: Claude Haiku 5.5 executor rejects a Sonnet 4.6 advisor

**Symptom.** An invoice-extraction job uses the advisor tool (beta) on the Claude Messages API. The request fails with a `400 invalid_request_error`, and the error names the executor and advisor pair.

```python
model = "claude-haiku-5-5"  # executor: does the extraction
tools = [
    {
        "type": "advisor_20260301",
        "name": "advisor",
        "model": "claude-sonnet-4-6",  # advisor: supplies guidance
    }
]
```

**Cause.** The executor suits the job, since Claude Haiku 5.5 is intended for high-volume, latency-sensitive tasks such as classification, extraction and routing. The advisor is the problem. Claude Sonnet 4.6 is the general capability floor for advisors, but reaching the floor is only half of the rule. In general the advisor must also be at least as capable as the executor, and `claude-sonnet-4-6` is not on the Haiku 5.5 list.

**A fix that fails too.** Replacing it with `claude-opus-4-6` produces the same error, because Haiku 5.5 does not accept that model either.

**Fix.** Choose one of the advisors that a Haiku 5.5 executor supports:

- Claude Mythos or Claude Fable at version 5.2, 5.1 or 5
- Claude Opus 5.6, 5.5, 5, 4.8 or 4.7
- Claude Sonnet 5.6, 5.5 or 5
- Claude Haiku 5.5 itself

Claude Sonnet 5.6, described as the best combination of speed and intelligence, is one such choice:

```python
tools = [
    {"type": "advisor_20260301", "name": "advisor", "model": "claude-sonnet-5-6"}
]
```

**Related case.** A Claude Sonnet 5 executor has exactly the same list, so it fails on `claude-sonnet-4-6` and `claude-opus-4-6` in the same way and accepts `claude-haiku-5-5` as an advisor.

**Prevention.** Look up the executor's supported advisors before sending, and repeat the lookup whenever either `model` field changes.